Claude in Chrome, the browser extension that gives Claude Code browser automation, is off by default in Enterprise organizations that have HIPAA enabled. An Owner can turn it on in **Organization settings > Claude in Chrome**. One warning applies: the organization's Business Associate Agreement (BAA) with Anthropic doesn't cover data sent to third-party sites through Claude in Chrome. Anthropic's HIPAA Implementation Guide has the list of Eligible Services.